Data governance is "a gating issue" for customers that choose their AI agent layer separately from their cloud infrastructure, according to Justin Spratt of the Australian AI and data analytics firm Quantium. He told Anthropic, in a Q&A about Claude Enterprise, that this is where partnerships with data platforms matter. It is also why Quantium has a relationship with Snowflake and Databricks, whose pipelines and governance layer Spratt described as strong.